Each morning a restaurant group's manager gets a briefing built from ten tools: reservations, staffing, deliveries, waste, reviews and five more. Claude calls them over separate turns, reads every raw reply and adds up the numbers itself.

Programmatic tool calling moves that work into a script that Claude writes and runs in a code execution container. Filtering, aggregation and other intermediate transformations happen in code, where they consume no model tokens. Several tool calls inside one code execution also carry less overhead than separate model turns. As a guide, calling 10 tools directly uses roughly 10 times the tokens of calling them programmatically and returning a summary, though actual savings vary with workload shape.

On the Claude API, include the code execution tool at version `code_execution_20260120` or later, set `"allowed_callers": ["code_execution_20260120"]` on each of the ten tools, and pick a supporting model such as `claude-sonnet-4-6`.